A release manager at an online retailer wants her team's deployments to follow the same steps every time, with a clear way out when something breaks. She is drafting a Claude Code plugin agent and needs an order of work. The example deployment-orchestrator agent in the sample `enterprise-devops` plugin, from the plugin-structure skill in Anthropic's plugin-dev plugin, defines its orchestration process as five numbered phases:

1. Planning
2. Validation
3. Execution
4. Verification
5. Rollback, marked "(if needed)"

The first four run in sequence: work out the plan, check that it can proceed, carry it out, then confirm the result. Rollback is the exception. It is run only if needed, so a release that succeeds ends at Verification. She can write the same five headings into her agent file and fill each one with steps.